Caching a system prompt from Ruby comes down to building an array of text blocks and marking the final one. In this Claude API request, a style guide comes first and a product manual comes last, so the manual's block holds `cache_control`. The array goes to `system_:`. Ordinary hash literals are accepted for the blocks because the Anthropic Ruby SDK defines the `OrHash` type alias.

```ruby
client.messages.create(
  model: :"claude-opus-5-6",
  max_tokens: 16000,
  system_: [
    { type: "text", text: style_guide },
    { type: "text", text: product_manual, cache_control: { type: "ephemeral" } }
  ],
  messages: [{ role: "user", content: "How do I reset the device?" }]
)
```